The `README.md` of a new breakout in anthropics/agent-sdk-workshop, the hands-on workshop for the Python Claude Agent SDK, covers three things: the scenario, test prompts, and "what to tinker with". Breakouts are the exercises where attendees assemble pre-built tools and sub-agents into an agent for a chosen use case. Writing this README is step five of adding one. Step six finishes the job by adding the breakout to the table in `02-breakouts/README.md`.